Shelf positions at a board-game café are assigned by staff, yet Claude is being asked for one on every rulebook it summarizes. The café's Java app overwrites the value afterward. The field has to remain `public` because other code reads it.

The cause lies in how the Claude Java SDK handles structured outputs, the feature that makes Claude's JSON match a schema derived from a class. Each `public` field and `public` getter becomes a schema property by default. Jackson's `@JsonIgnore` removes one:

```java
import com.fasterxml.jackson.annotation.JsonIgnore;

static class Game {
    public String title;
    public int maxPlayers;

    @JsonIgnore
    public String shelfPosition;
}
```

Now the schema holds only `title` and `maxPlayers`. The annotation works on a `public` getter as well.

One limit applies: each class needs at least one property. If all `public` members carry `@JsonIgnore` and nothing else yields a property, a validation error occurs.